**Worked example: holding advice to about 100 words**

A developer builds a coding agent on the Claude Messages API with the beta advisor tool (`advisor_20260301`, header `advisor-tool-2026-03-01`), in which an executor model asks an advisor model for strategy. She wants advice of at most 100 words or so, plus a firm bound on latency.

She starts with the prompt. A requested word limit can be exceeded, so she takes about 80 percent of her ceiling, which is 80 words. Her framework prefixes this line to the user message once and retains it, the placement that proved most effective in Anthropic's tests:

```text
(Advisor: please keep your guidance under 80 words. I need a focused starting point, not a comprehensive plan.)
```

That line nudges toward brevity but guarantees nothing. Her latency bound calls for a hard ceiling, so she also caps thinking plus text per call in Python, with Claude Opus 5.6 advising:

```python
tools = [
    {
        "type": "advisor_20260301",
        "name": "advisor",
        "model": "claude-opus-5-6",
        "max_tokens": 2048,
    }
]
```

Using both is a supported combination. Should a call reach the cap, the API appends `[Advisor output truncated at max_tokens=2048.]` to the advice for the executor to see. Her client would see that marker as well if the result were a plaintext `advisor_result`. Without `max_tokens` on the tool, no such marker would appear.

Finally she runs her own evaluation. Anthropic's figures for the cap come from a hard reasoning benchmark, where advice runs much longer than the 1,400 to 1,800 tokens usual for lighter work, and accuracy differences there were within noise. She uses them only to estimate the savings ratio.